At launch, the reference custom tool loop, the restart-safe TypeScript client that answers custom tool calls in Claude Managed Agents (beta), looks at the session's history before doing anything else. If the last turn recorded there is over, the loop ends at once. This check fixes the order of operations for the client: send the `user.message` event with `client.beta.sessions.events.send` first, then start the loop. The loop needs `@anthropic-ai/sdk` 1.19.0 or later.